A cleanup step that passes on most runs and fails on some is a typical symptom in Claude Managed Agents clients that archive or delete a session straight after leaving the stream loop. The failing runs return HTTP 400 with "cannot delete/archive while running." The cause is ordering: `session.status_idle` reaches the SSE stream a little ahead of the update to the status that can be queried, so `sessions.archive()` or `sessions.delete()` may arrive too soon. The behavior is called the post-idle status-write race.